**A Reader role is a Reader role, right? Anthropic's app already shows as Reader on our Azure subscription because I added it through the Azure portal, so why would the Verification Portal say "Couldn't verify access"?**

How the role was granted matters here. If Anthropic's app got the Reader role in some way other than the Verification Portal's setup, such as by hand in the Azure portal, that assignment needs to be replaced.

After you've waited a minute, retried, and ruled out the causes listed under the message, do this:

1. Delete the Reader role assignment that you added manually.
2. Have a subscription owner run the second of the Verification Portal's two commands again.

If the commands are no longer on screen, **Back to instructions** shows the setup again.